For its Rivet Event-Driven API Orchestrator use case, the partner-built Zoom plugin for Claude lists a skill chain, meaning the set of skills tied to that use case. The chain has four entries, given in this order: rivet-sdk, oauth, rest-api and team-chat. The use case itself covers a Node.js backend, built with Rivet, that pairs webhook event handling with Zoom REST API actions through typed module clients.